Hard-coded in a config file at a telecom-billing vendor is the fingerprint its home-built checker trusts, and the maintainer wonders how much notice he will get before that value goes stale. For the Access Transparency transparency log (beta), Anthropic announces a planned signing-key rotation and its switch date in the published key fingerprints at least 30 days ahead.

What he must do depends on the checker's design. A verifier that pins the published fingerprints, as his does, needs both the new fingerprint and its switch date added before that date arrives. A verifier that instead holds the verifier key set locally fetches the set again when it meets a signature whose key hash it does not hold. Teams running `axt-verify`, Anthropic's open-source verifier, upgrade on the switch date to the release carrying the new key.